# Troubleshooting `AnthropicGoogleCloud` configuration in Python

`AnthropicGoogleCloud` is the Anthropic Python SDK client for Claude Models on Google Cloud (Anthropic managed). Unless it is given a base URL, it derives the gateway URL itself, and several arguments are required only in that case.

**The client constructs fine, but the first request raises an error asking for `project`.** The project is resolved lazily. When `project` is omitted, the client takes it from an explicit `credentials=` object that exposes one, such as a service-account credential's `project_id`. Otherwise it back-fills the value on the first request from the project that Application Default Credentials (ADC) resolve to: a service-account keyfile, the `GOOGLE_CLOUD_PROJECT` environment variable, or instance metadata. Plain user ADC, an explicit `token_provider`, and credentials without a project leave nothing to resolve. Pass `project=` or set `ANTHROPIC_GOOGLE_CLOUD_PROJECT`.

**Organization calls work, but Messages calls do not.** Check `workspace_id`. With a derived URL, routes under `/v1/organizations`, `/v1/user_profiles` and `/v1/compliance` go to the project's organization endpoint and need no workspace ID, while every other route requires one. Supply a `wrkspc_...` value directly or through `ANTHROPIC_GOOGLE_CLOUD_WORKSPACE_ID`.

**The location cannot be set from the environment.** No environment variable exists for `location`. Pass it as an argument whenever the client derives the base URL:

```python
client = AnthropicGoogleCloud(
    project="your-gcp-project",
    location="us-central1",
    workspace_id="wrkspc_...",
)
```

**Requests go to an unexpected address.** Look for a `base_url` argument or an exported `ANTHROPIC_GOOGLE_CLOUD_BASE_URL`. Either one overrides the derived gateway URL for every route.